**Why the same checkbox appears for every workspace**

Turn on Enterprise Frontier Safeguards (beta) for three Claude Platform workspaces and, in some organizations, the Claude Console will show a mandatory checkbox about protected health information three times. This is expected. It happens when an organization with access to the feature has two arrangements with Anthropic at once: a Business Associate Agreement (BAA) and Legacy Zero Data Retention (ZDR).